Claude Models on Google Cloud (Anthropic managed) is built for customers who want day zero access to all beta and generally available Claude Platform features, with new features and betas shipping the same day they go live on the native Claude Platform. Anthropic says the offering is best for customers who want full Claude Platform feature parity, accessed through Google Cloud.